Lin runs operations tooling for an online school. Her script for removing old key configurations from the Anthropic organization prints only the HTTP status when it fails, so the on-call staff see a bare number and have to guess what went wrong.

Delete External Key, the beta organization endpoint `DELETE /v1/organizations/external_keys/{external_key_id}` of the Claude API, puts a more specific code in the response body. The field to read is `error.details.error_code`. Two values are listed for this endpoint: `external_key_in_workspace_policy`, with HTTP status 400, and `sandbox_egress_restricted`, with HTTP status 403.

Those two codes aren't the only possible failures. Any Claude API method, including this one, can also return the general HTTP errors. Lin's script should print `error.details.error_code` beside the status when it finds one of these codes, and keep a fallback branch that handles the general errors.